URL, header and API version all change between Azure VMs or VM Scale Sets and App Service, Functions or Container Apps when Python code fetches a managed identity token for the Claude API. The `resource` (`api://<APP_ID>`, from the audience app registration) and the `access_token` response field stay the same. With several user-assigned identities, a `client_id=<IDENTITY_CLIENT_ID>` parameter picks one. What tells the platforms apart is whether `IDENTITY_ENDPOINT` is set.

```python
import os
import requests

def fetch_entra_token() -> str:
    if endpoint := os.environ.get("IDENTITY_ENDPOINT"):
        # App Service, Functions, Container Apps
        url, version = endpoint, "2019-08-01"
        headers = {"X-IDENTITY-HEADER": os.environ["IDENTITY_HEADER"]}
    else:
        # VM, VM Scale Set
        url = "http://169.254.169.254/metadata/identity/oauth2/token"
        version = "2018-02-01"
        headers = {"Metadata": "true"}
    response = requests.get(
        url,
        headers=headers,
        params={"api-version": version, "resource": "api://<APP_ID>"},
        timeout=5,
    )
    response.raise_for_status()
    return response.json()["access_token"]
```